DualEntry, a Claude marketplace plugin for DualEntry accounting data, can fuzzy-match customers, vendors and accounts, as its listing states. Fuzzy matching means finding close matches as well as exact ones. The plugin's tool list includes two tools for entities, `search_entities` and `save_entity`, along with `list_companies`.